"Can you track this every week?" a landscaping contractor types, after listing a few numbers he keeps losing sight of, among them how much customers owe him and how long those invoices have been open. He never says the word "report."

The request still belongs to report-builder, a skill in Anthropic's Small Business plugin. Its description says to use it whenever an owner asks for a report, dashboard, KPI pack, metrics summary or recurring numbers, and to "Reach for it even when the owner names the metrics without using the word report." Other phrasings it lists include "I need to see these numbers monthly" and "put together a KPI dashboard." Its range runs from "sales by location versus last year" to AR aging (accounts receivable sorted by how long they have been outstanding) to labor as a percentage of revenue.